Priya runs operations for a small furniture retailer. She has a table of monthly returns by product line and needs a clean picture of it for the quarterly report, but she is not sure which kind of chart suits the numbers.

The create-viz skill handles this job. It belongs to the Data Analyst plugin in Anthropic's knowledge-work-plugins GitHub repository and creates publication-quality data visualizations with Python. It is meant for turning query results or a DataFrame (a pandas table) into a chart, picking the right chart type for a trend or comparison, producing a plot for a report or presentation, or building an interactive chart with hover and zoom.

Priya installs the plugin with these two commands:

```
claude plugin marketplace add anthropics/knowledge-work-plugins
claude plugin install data@knowledge-work-plugins
```

She then runs `/create-viz` and pastes in her returns table.